**Keeping SMB, VXLAN, or WireGuard working on a runner VM**

An SMB mount, a VXLAN link, or a WireGuard tunnel on a Claude Code runner's Linux VM can stop working once the nftables egress rule for the self-hosted Agent Proxy (public beta) is in place. Each one the VM depends on needs its own exception, written before the rule is loaded. For a file server, use `ip daddr <smb-server-ip> tcp dport 445 accept`. For a tunnel, use `ip daddr <tunnel-peer-ip> udp dport <peer-port> accept`. These exceptions belong in `/etc/claude-runner-egress.nft`, above the final `drop` of the `output` chain.